**Is it too late to stop a running batch?**

A developer who notices a mistake in a batch of requests already submitted through the Claude API's Message Batches API can still call it off, provided processing hasn't ended. Any moment up to that point is allowed. Requests that are underway and can't be interrupted may run to completion regardless. The operation to use is Cancel a Message Batch, listed in the beta API reference as a POST to `/v1/messages/batches/{message_batch_id}/cancel`, with the batch's ID in the path.